**How proposals are filtered in Doppel's self-healing loop**

Doppel, a social engineering defense company, calls its email detection system self-healing because it learns from real-world threats and proposes its own repairs. The loop begins with an outside signal, such as a customer correcting a verdict or an analyst reclassifying an alert. When the gap lies in how Doppel understands email threats, Claude diagnoses the miss and proposes a detection change. Doppel ran this loop on Claude Opus and moved it to Claude Fable in November.

Two automated checks stand between a proposal and a person. A separate Claude validator tests whether the change generalizes beyond the example that prompted it, and Doppel's evals, its scored tests of detection quality, grade the change. Because of these filters, most proposals never reach a human, and a reviewer sees only the best candidate from each run. The loop was not fully autonomous when Anthropic published its case study: a person still reviewed, validated and deployed every fix.

The case study reports that a fix can be created and tested within hours, compared with days, weeks or months before, and that daily releases carry fixes to production. Engineers spend less time firefighting as a result and more time on new products. Natasha Mohanty, Doppel's SVP of Engineering, put it this way: "Instead of patching one miss at a time, they're building the systems that patch themselves."

According to the case study, Doppel is exploring related uses for this workflow and is building the same self-healing approach into the rest of its products as it expands its platform to protect agents and people.